Accepting the terms, connecting a bucket and creating workspaces are the three jobs that come before any customer is onboarded, whichever path a company later takes. They are done one time for the whole organization. Next, the company asks itself who will hold the key and the storage bucket for safety data, and whether its end users exchange open-ended prompts and output with Claude. Those answers select the route for offering Enterprise Frontier Safeguards (EFS) to customers, which is in beta and requires Anthropic's approval.